`id`, `display_name` and `description` are read-only attributes that the `anthropic_beta_claude_tag_bundles` data source, in the public beta Anthropic Terraform provider, returns for each Claude Tag Bundle. The `id` is the Bundle's identifier and starts with `capp_`. The `display_name` is the Bundle's name and is always set. The `description` says what the Bundle is for and is null when the Bundle has none.